**Surely the customer's token caps the damage even if a key is lying around?**

*We use Linked billing's per-customer OAuth tokens so that a sandboxed agent can bill only its own customer. The image also happens to have `ANTHROPIC_API_KEY` set. Harmless?*

It isn't harmless. The token's limit applies only to requests that the token authenticates. If the API key goes out on a request, the Claude API authenticates that request with the key, and it isn't limited to that customer anymore. The exposure exists in any process where `ANTHROPIC_API_KEY` might be set beside a customer's access token, since some clients, such as the `ant` CLI, send the key in the token's place.

Unset `ANTHROPIC_API_KEY` wherever a customer's token is in use. Linked billing is part of Claude Platform OAuth, which is in beta.